**Q: Where does the new connect token go on a Docker Compose install of a Claude Enterprise MCP tunnel, and with what permissions?**

It goes in `data/connect-token`, with mode `0400` and owner and group `65532`. Writing it replaces the stored token, so first confirm that your secrets manager holds the old one, and keep it there until it's revoked. Then run this from the deployment directory:

```bash
(
  sudo -v && printf 'Connect token: ' && read -rs TOKEN; echo
  [ -n "$TOKEN" ] && printf %s "$TOKEN" |
    sudo install -m 0400 -o 65532 -g 65532 /dev/stdin data/connect-token &&
    sudo ls -l data/connect-token
)
```

The final `ls -l` is your check: the listing should show the current time and a size above zero. Stay in the same shell for the remaining replacement steps.